You can tell when Claude is writing to or reading from its own cross-session notes in Claude Code, because the session displays a short message. These notes make up auto memory, which Claude authors itself, unlike CLAUDE.md files, which you write. An update to the notes shows up with wording like "Saved 2 memories", and a read shows up with wording like "Recalled 2 memories".